**Q: I assume a STEP export from Claude 3D Builds gives me the full feature history, and that deleted parts are completely gone. Correct?**

Neither holds. STEP is the export format that Claude 3D Builds (beta on Pro, Max, and Ultra plans) offers for opening a design in other computer-aided design (CAD) programs. The file contains the design's shapes, but the feature history is not included. Meshes, such as scans and sculpted figures, can't go out as STEP at all. As for deletions, a STEP export can retain a little data from a part you removed. When that deleted part is confidential, share an STL or 3MF file instead.